To hold on to a skill you built in Claude before your personal account moves into a Team or Enterprise workspace, save it yourself first. Open Customize > Skills, select the skill, open its "..." menu, and choose "Download." This step is needed because custom skills are not carried over by the migration at all, and whatever remains in the personal account is deleted once it closes.